**How to harden the webhook path of a Zoom meeting system**

These steps follow the event plane (webhook ingestion and asynchronous projection) of the distributed meeting fallback architecture documented in the Zoom plugin, found under partner-built/zoom-plugin in the GitHub repository anthropics/knowledge-work-plugins. In that design, webhooks pass through signature verification and URL validation, enter a queue such as Kafka, SQS or Rabbit, and are applied by projection workers to a meeting state store.

1. **Refuse what cannot be verified.** When a webhook fails verification, respond with `401`. As the fallback for that failure, send an alert to the security pipeline.

2. **Let the queue absorb processor downtime.** If the webhook processor is down, the first response is to buffer events in the queue. The fallback is a dead letter queue (DLQ), which holds messages that could not be processed, together with a replay job.

3. **Record time and transitions.** Webhook events can arrive out of order. The architecture recommends persisting `last_seen_event_ts` along with each meeting's status transitions in order to handle that.

4. **Block backward moves.** Add monotonic transition guards, which are checks that let a status move only forward. The architecture's own example is to never move `ended -> in_progress`. A meeting already stored as `ended` stays `ended` even when a late event would set it to `in_progress`.

Steps 1 and 2 come from the architecture's fallback matrix, which gives a primary response and a fallback for each failure. Steps 3 and 4 come from its distributed state rules.